`GET /work-item` on `cma-dispatcher` (anthropics/anthropic-cli) returns a sandbox pod's CMA work item with these fields:

```
{"session_id","work_id","secret","base_url","environment_id"}
```

The `secret` field is the work queue's secret payload, verbatim. A 404 means that nothing is assigned to the pod yet and the caller should retry. A 410 means that the pod's work item is closed and the pod must not expect another.